**Tracing why an MCP server runs on the SSH host in Claude Desktop**

If an MCP server is running on the remote machine during a Claude Desktop SSH remote session, look at how it was added. It may be defined on the host in Claude Code's own configuration, for example in a project's `.mcp.json` or the SSH user's `~/.claude.json`. The user may have entered it as a local server under **Settings > Developer**. Or it arrived in a plugin that Claude Desktop copied to the host, meaning any copied plugin other than those in the `org-plugins` directory.